To build its online shop, a seed merchant scans its printed catalog at 1075x1520 pixels per page and asks Claude where each price table begins. The developer has already turned Claude's answer into fractions between 0 and 1 and now needs a pixel position for cropping the sharp original scan.

Those fractions are relative coordinates: Claude's pixel values divided by the dimensions of the resized image it processed. Placing the point on the original takes one multiplication per axis, by the original width and the original height. A standard-resolution-tier model processes this page at 924x1307, which gives the following in Python:

```python
rel_x, rel_y = 462 / 924, 653.5 / 1307
print((rel_x * 1075, rel_y * 1520))  # (537.5, 760.0)
```

The result is right only if the resized dimensions were computed with the limits of the tier of the model actually called.